An operator who limited which PostgreSQL roles can reach the self-hosted Claude Managed Agents database has an extra step during a restore. The backup is loaded into a newly created database, and every role can connect to a new database and read the live session text in it. Timing matters, so act immediately after creation. The settings to repeat are the current database's `CONNECT` restrictions and its default privileges.